**How should I type a `PreToolUse` hook in the TypeScript Claude Agent SDK so I can get at `tool_input` properly?**

Type the callback as `async (input: HookInput): Promise<HookJSONOutput>` and narrow on the event name first. `HookInput` is a discriminated union on `hook_event_name`, so checking that field gives TypeScript the `tool_input` shape for that event. Register the callback in the `hooks` option of `query()`, with a matcher naming the tool:

```typescript
import { query, type HookInput, type HookJSONOutput } from "@anthropic-ai/claude-agent-sdk";

const auditBash = async (input: HookInput): Promise<HookJSONOutput> => {
  if (input.hook_event_name !== "PreToolUse") return {};
  const toolInput = input.tool_input as { command?: string };
  console.log(toolInput.command);
  return {};
};

for await (const message of query({
  prompt: "Refactor the auth module",
  options: {
    hooks: { PreToolUse: [{ matcher: "Bash", hooks: [auditBash] }] }
  }
})) {
  if (message.type === "result" && message.subtype === "success") {
    console.log(message.result);
  }
}
```

Returning `{}` makes no decision, which leaves normal permissions in effect.